Security practitioners and their leaders who want to give Claude a larger security project can attend a free Anthropic session that takes 90 minutes and happens online. Anthropic built it for individual contributors in security as well as the people who lead security work, and offers it on multiple dates. Its full title is "Claude for Security Leaders, Level 2: From Findings to Fixes at Scale."